**A regex that the tool loop doesn't need**

After seeing short labels for background jobs in Claude's thinking, Oksana began drafting a regular expression for her tax-form scanning agent. She planned to extract each label and attach it to the outcome that she sends later.

She can delete it. With async tools, the Claude API adds its own text to running results (`"status": "running"`) and late results (later results for the same call), and it might add a paragraph to the system prompt when the wait tool is in `tools`. The application doesn't write or parse any of this text.

The labels are the short reference that each async call receives. Only Claude uses the reference, and it isn't the call's `id`. Oksana ties a late result to its call through `tool_use_id`:

```json
{
  "type": "tool_result",
  "tool_use_id": "toolu_01",
  "content": "14 pages scanned."
}
```